Anthropic-managed storage is an arrangement in which Anthropic stores encrypted copies of a Claude workspace's prompts and responses. Because those copies exist, a workspace that uses it isn't on Enterprise Frontier Safeguards (EFS). EFS, which is in beta, is Zero Data Retention for eligible organizations: Anthropic retains no prompts or responses, and Sealed Safety Data goes to customer-owned storage. The fact that the copies on Anthropic-managed storage are encrypted does not put the workspace on EFS.